`client.messages.batches.retrieve(messageBatch.id)` is the TypeScript SDK call used to poll a batch in Claude's Message Batches API, where Messages API requests are processed asynchronously. It takes the `id` returned when the batch was created. Calling it in a loop and stopping at `processing_status === "ended"` waits out the batch. The 60-second pause below is an example interval.

```typescript
let batch;
while (true) {
  batch = await client.messages.batches.retrieve(messageBatch.id);
  if (batch.processing_status === "ended") break;
  await new Promise((resolve) => setTimeout(resolve, 60_000));
}
console.log("Batch complete!");
```